**Sorry if this is basic. Azure access checked out fine, then the portal said "This subscription couldn't be linked". Who do I talk to, and what should I have ready?**

Talk to your Anthropic account team, and give them the Azure subscription ID. That is the remedy for this message in Anthropic's Verification Portal.

The message comes after access was verified, so leave the setup in Azure as it is. Some other messages at this stage allow a further linking attempt, but this one goes to the account team. If your own customers use Claude through your product, you should likewise contact the account team and not link the subscription again.